`alias_httpx()` is a function in `httpx2`, the fork of `httpx` that the Anthropic Python SDK uses to send requests. After it runs, `import httpx` resolves to `httpx2` throughout the process. This lets tools that patch `httpx` itself observe SDK traffic, which by default they do not see. Examples are OpenTelemetry's `HTTPXClientInstrumentor`, Sentry's `httpx` integration, `respx` and `pytest-httpx`. Call it once at startup, ahead of any import of `httpx`.

```python
import httpx2

httpx2.alias_httpx()  # once, before anything imports httpx
```